**Code review: resource contents in an MCP server**

A pull request for a Model Context Protocol (MCP) server targeting schema version 2026-07-28 builds these two objects, both intended as `TextResourceContents`, the type that holds the text of a resource:

```json
{ "type": "text", "mimeType": "text/plain", "text": "Resource content" }
```

```json
{ "uri": "file:///example.png", "mimeType": "image/png", "text": "iVBORw0KGgo..." }
```

**Comment on the first object.** This mixes two types. The `"type": "text"` pair comes from `TextContent`, the content block for text passed to or from an LLM, which at its smallest is `{"type": "text", "text": "Tool result text"}`. `TextResourceContents` does not define `type` at all. It does need `uri`, which is missing here. Only `uri` and `text` are required; `mimeType` is optional and is given if known, and `_meta` is optional too. Please change it to:

```json
{
  "uri": "file:///example.txt",
  "mimeType": "text/plain",
  "text": "Resource content"
}
```

**Comment on the second object.** A PNG is binary data, and encoding it does not make it a text item. The rule for `TextResourceContents` is that `text` must be set only when the item can really be represented as text. Use `BlobResourceContents` for this file and move the base64-encoded string into its `blob` field. The `uri` and `mimeType` values can stay as they are:

```json
{
  "uri": "file:///example.png",
  "mimeType": "image/png",
  "blob": "iVBORw0KGgoAAAANSUhEUgAAAAEAAAABCAYAAAAfFcSJAAAADUlEQVR42mNk+M9QDwADhgGAWjR9awAAAABJRU5ErkJggg=="
}
```

If either object is to be embedded in a prompt or tool call result, wrap it in an `EmbeddedResource`, which has `type: "resource"` and accepts either kind in its `resource` field.